A contractor extending a Claude for Manufacturing report wants to load a typeface from his usual font server and asks which fonts the pages are supposed to use.

The plugin's artifact style uses the IBM Plex family: IBM Plex Sans Condensed for display, IBM Plex Sans for body text and IBM Plex Mono for monospace.

```css
--font-display: 'IBM Plex Sans Condensed', 'Arial Narrow', sans-serif;
--font-body: 'IBM Plex Sans', -apple-system, BlinkMacSystemFont, sans-serif;
--font-mono: 'IBM Plex Mono', 'SF Mono', Consolas, monospace;
```

His own server is not an option. The fonts load from Google Fonts, which the style guide says is the one host the artifact sandbox allows:

```html
<link rel="preconnect" href="https://fonts.googleapis.com">
<link href="https://fonts.googleapis.com/css2?family=IBM+Plex+Sans+Condensed:wght@500;600&family=IBM+Plex+Sans:wght@400;500;600&family=IBM+Plex+Mono:wght@500&display=swap" rel="stylesheet">
```